# Two boundaries in Enterprise Frontier Safeguards: the workspace and the organization

Planning for Enterprise Frontier Safeguards (EFS), in beta on Claude Platform, draws lines at two levels, and each level answers a different question.

The workspace decides which requests EFS covers. Where EFS is on, every request to every model is included. Traffic that should stay outside EFS goes to a separate workspace, and the Default Workspace can't use EFS at all.

The organization decides where protected health information (PHI) may go. In the Verification Portal (portal.anthropic.com), a customer confirms which organizations don't process PHI, usually while creating or linking one, and Anthropic keeps a no-PHI record. The record applies to the whole organization and prevents it from turning on HIPAA readiness. Isolating PHI in its own workspace is therefore insufficient: those workloads run in an organization that doesn't get EFS.

For a company that has or needs a Business Associate Agreement (BAA), the layout depends on Legacy Zero Data Retention (ZDR):

- **No Legacy ZDR.** EFS runs in an organization where no workspace holds PHI. A separate organization with HIPAA readiness turned on takes the PHI workloads.
- **Legacy ZDR that BAA coverage relies on.** EFS goes in a new organization. PHI workloads run in the Legacy ZDR workspace, in an organization without the no-PHI record.
- **Legacy ZDR that BAA coverage doesn't rely on.** EFS again goes in a new organization, and PHI workloads run in a separate organization with HIPAA readiness turned on.

In both Legacy ZDR cases, the company contacts its Anthropic account team about the new organization before accepting the EFS terms.